**Q: `check-mail` shows no errors, so all the settings on my self-hosted Claude Managed Agents server are good, yes?**

Not necessarily. The `check-mail` command shows the mail-related settings errors. The server log shows all of them, including `console.url is not an https URL`, `console.url carries a path`, and `a key is written twice`. Read the log as well.

On Docker Compose:

```
docker compose logs migrate cma-server
```

On Kubernetes:

```
kubectl -n cma-server logs -l anthropic.com/role=server --tail=-1 --prefix
```

Search the log before you restart the server. Then fix whatever it reports, and restart the server afterward.